A marketing lead, Annika, has six colleagues following a Slack thread about a product launch. She needs to move the pricing part elsewhere, but the last time she started a separate thread by hand, half the group kept replying in the old one because they never learned where the talk had gone.

The `!fork` command of Claude Tag (Claude in Slack) leaves a pointer for her. In the launch thread, which is in a public channel and already includes Claude, she sends:

```text
@Claude !fork compare the two pricing options for the launch page
```

Once the new thread exists, Claude replies in the original thread with a link to it. Anyone reading along can follow that link to where the conversation continued. The connection runs both ways, since the message that opens the new thread links back to the launch thread.